# Thread helper and tool runner side by side

Two SDK components can put a conversation on a message thread, the Claude Messages API beta in which the server briefly stores the history and later requests send only new messages. Their defaults differ.

| | Thread helper | Beta tool runner |
| --- | --- | --- |
| Uses a thread | Because you created it | By default, in SDK releases that ship the helper, on platforms that support threads |
| On `thread_unsupported_request` | Error reaches your code, unless created with `continue_unthreaded` | Uses `continue_unthreaded`: re-sends the turn and all later turns without `thread` |
| Changing `system` or `tools` | New thread from params, or a fork updated before its first turn | New runner (a new thread), or a runner created with the thread off |

A helper can match the runner's fallback. Python passes `unsupported_request_behavior="continue_unthreaded"` and TypeScript passes `unsupportedRequestBehavior: "continue_unthreaded"`. A default helper also lets `thread_fingerprint_mismatch` through to the caller.

Both components share one limit: on a thread, `system` and `tools` can't vary between turns. They also share a hazard when an existing conversation continues under new values. These models treat earlier `thinking` and `redacted_thinking` blocks as invalid after such a change, and can answer the create request with a 400:

- Claude Fable 5.2 and Claude Fable 5.1
- Claude Mythos 5.2 and Claude Mythos 5.1
- Claude Opus 5.6 and Claude Opus 5.5
- Claude Sonnet 5.6 and Claude Sonnet 5.5
- Claude Haiku 5.5

The remedy is to leave those blocks out. With the helper, that means building the new thread from its params after stripping the blocks from `messages`, since a fork retains them. With the runner, strip them from whatever conversation carries over.